Opening the Claude for M365 task pane again in an Excel, PowerPoint, or Word file can bring back the user's most recent conversation in that file. After a Save As copy, a rename, or a move to another folder, the add-in still recognizes the file, but it only offers the earlier conversation instead of reopening it. Recognition relies on a random identifier that is written into the document when the pane opens and that Save As carries into copies. That add-in setting is `claude.fileId`.